**An assistant ran an eval-based latency search on my Claude API project and recommended a setup. Am I supposed to just ship it?**

No, the choice is yours. A measured latency search produces two results: the fastest eligible configuration that costs no more per task than your current setup, and the fastest eligible one within your cost limit. A configuration here is a model, effort and thinking setting, together with the combination of changes it carries.

The search should recommend one of those two and say what would change that recommendation. If your report names a winner without that second part, ask for it. You can accept the recommendation, take the other result, or choose a different configuration altogether.